**De-fluffing a proposed change**

A de-fluff pass trims a proposed change before the `/claude-api hillclimb` loop applies it to a Claude-powered app. Three kinds of text are cut: platitudes, sentences that only restate default behavior, and advice with no operational content. "Think step by step" and "be careful" are typical examples of the last kind. The pass belongs to every round of iterating against the eval, since fluff builds up gradually, with each added sentence looking reasonable when read alone.